The SPIFFE Workload API attests the process that calls it, which limits where `spire-agent api fetch jwt` works when verifying Workload Identity Federation with the Claude API. For a Kubernetes registration entry, run the command in a pod that satisfies the entry's selectors and mounts the agent socket; `kubectl exec` is one way in. For VMs and bare metal, run it as the user or process that the entry's `unix:` selectors match. An unattested host shell gets `no identity issued`, the failure seen most often at this step.